**Runbook: rolling out new OAuth scopes to linked customers**

Use this procedure when customers already connected through Linked billing (beta, Claude API) need to approve a different set of scopes, such as `billing:attribution offline_access` in place of `billing:attribution`. Linked billing lets your back end bill Claude API requests to a customer's Claude organization through a connection between that organization and one of your user profiles.

**What a successful change does.** After the customer approves, your back end runs the code exchange. For a change of scopes, the exchange ends the earlier connection, ends its OAuth tokens, and creates a new connection with its own ID. Overwrite the stored connection ID and OAuth tokens with the new values.

**What a 5xx response means.** A server error from this exchange doesn't tell you that things stayed as they were. The earlier connection might already be gone. Until a new exchange succeeds, the requests that you bill to this customer are refused.

**Recovery steps.**

1. Send the customer through approval once more, asking for the new scopes. The approver needs the Admin or Billing role in the customer's Claude organization.
2. Run the code exchange. If it succeeds, store the connection ID and OAuth tokens that it returns.
3. If it returns `invalid_grant`, unlink the customer and have them link again.

**Checking the state.** In the Claude Console, your app's **Overview** tab lists the customer under **Linked customers** with a connection ID, which should match the one you stored. Your User profiles page shows the profile as **Linked**, a status that only members with the Admin role see.